The `effort` setting can be placed on the model configuration of a Claude Managed Agents agent, a capability added on July 22, 2026. It is not a top-level field of the agent. When you create the agent, pass `effort` inside the `model` object, and the level you choose becomes part of that agent's model configuration.